**Plugin programs that still run with local MCP servers blocked in Claude Desktop on 3P**

Hooks in user-added and marketplace plugins run programs on the device, and so do those plugins' language servers in Code sessions. Neither is stopped when an administrator of Claude Desktop on third-party (3P) blocks the plugins' local MCP servers. The block has two further limits: Code sessions may still launch servers from plugins that the organization requires or automatically installs, and Claude Code's own managed settings can take precedence over the app's restrictions. The setting that produces this block is `isLocalDevMcpEnabled` at `false`.